**Materializing a memory store in Claude Managed Agents**

Materializing a memory store means downloading it into the sandbox where the agent runs and syncing the agent's changes back to the store. In Claude Managed Agents (beta), this job is what separates the two environment types. Anthropic's infrastructure performs it for cloud environments. For a self-hosted environment, the worker that you run performs both the download and the sync.